**Should I be attaching individual secrets to my Claude Managed Agents session, or some kind of group of them? The two IDs in the URL threw me.**

You attach the group. Claude Managed Agents (beta header `managed-agents-2026-04-01`) arranges secrets in two levels. The outer level is the vault, found under `/v1/vaults`, and it is the thing a session references through `vault_ids`. The inner level is the credential, one individual secret stored inside a vault. That nesting explains the two IDs in the path:

```
/v1/vaults/{vault_id}/credentials/{credential_id}
```

The first ID picks the container and the second picks the secret in it. The Python and TypeScript SDKs mirror the nesting, with `client.beta.vaults.*` for vaults and `client.beta.vaults.credentials.*` for the secrets inside them.